Anthropic's standard data retention policy governs two things tied to a Skill: its definition and the execution data from running it. This holds even for an organization that has a zero data retention (ZDR) arrangement, because such arrangements leave this feature out. The feature in question is Agent Skills, which extends Claude with packaged instructions and resources, and it is listed as not eligible for ZDR.